**Q: I've run procurement for years, and I assume the cost part of `/vendor-review` in Anthropic's Operations plugin just adds up license fees. True?**

No. The cost analysis in the `/vendor-review` skill, from the Operations plugin in anthropics/knowledge-work-plugins, is built on total cost of ownership, and its evaluation framework says so in the words "not just license fees". Four further kinds of cost are part of the analysis:

- Implementation and migration costs
- Training and onboarding costs
- Ongoing support and maintenance
- Exit costs, such as data migration and contract termination

The analysis thus covers the expense of getting started with a vendor, the expense of staying with it, and the expense of leaving it, alongside the license price.